A music school director asks Claude to rank her HubSpot leads. The best comes out at 22 and the worst at 15, and she wonders whether that gap tells her anything.

By the rule in the lead-triage skill of Anthropic's Small Business plugin, it doesn't. The skill tells Claude to check for flat scores before showing a ranked list. If the top and bottom composite scores (the 0–100 totals) differ by less than 10 points, the scoring model has not separated anything, and Claude is to say so plainly. The skill supplies the wording: "These leads score almost identically — your CRM has no logged emails, calls, or site visits for them, so the engagement and fit signals are all empty. Here they are ordered by what the CRM does know." Her 7-point spread falls under the threshold.